**Turning on teammates in Claude Code**

Before Claude Code can run several instances as a team with a lead and teammates, you have to opt in, because agent teams are experimental and off by default. There are two places to do it: the shell environment and the settings.json file. Either way, the switch is one environment variable given the value `1`, and its name is `CLAUDE_CODE_EXPERIMENTAL_AGENT_TEAMS`. In settings.json the entry looks like this:

```json
{"env": {"CLAUDE_CODE_EXPERIMENTAL_AGENT_TEAMS": "1"}}
```